Connecting Claude to a messaging service without pasting an API key or storing a secret in a config file is possible with Bird, whose Claude marketplace plugin has users sign in with Bird when connecting. Access is limited to the permissions the person already has, so Claude receives nothing beyond them. Anyone who wants to withdraw that access can revoke it from their Bird profile.